**When a file path holds a null byte in Claude Code**

File systems and search tools reject null bytes, so Claude Code catches them before a file tool runs with one. If Claude passes a path or pattern containing `\0` to Glob, Grep, Read, Write, Edit or NotebookEdit, only that one call fails and the turn goes on. Claude receives a message telling it to take the byte out and retry, which leaves you with nothing to fix. You can recognize the error by its wording, which begins with the tool and argument, as in `Read file_path cannot contain null bytes`.